**Meeting minutes: planning where our Managed Agents workloads run**

**Item 1: platform.** Priya reported that Claude Managed Agents is in beta, under the header `managed-agents-2026-04-01`, on four platforms: the Claude API, Amazon Bedrock, Claude Platform on AWS, and Claude Models on Google Cloud (Anthropic managed). Security settings vary among them. Bedrock lacks some settings and has other defaults for some. On Google Cloud, access through Google Cloud IAM has to be understood before workspaces are relied on to limit access. *Agreed:* start on the Claude API.

**Item 2: sandbox.** Wen asked whether to self-host the sandbox in which the agent's tools run. Self-hosting is recommended only when tools must run on infrastructure you control, and the cloud sandbox is recommended otherwise. *Agreed:* cloud.

**Item 3: session data.** Sessions are stateful resources, and a transcript lasts until someone deletes it. Priya added for the record that Managed Agents is not eligible for zero data retention (ZDR), apart from self-hosted Managed Agents under Legacy ZDR. *Agreed:* write the events we want to keep to our own logs, then delete sessions that are no longer needed.

**Item 4: IP allowlist.** Choosing the first-party Claude API meets one condition for considering this optional control. The other is that the organization's requests come from fixed public IP addresses that it controls. Wen warned that addresses missing from the list can be locked out, and that an organization admin is the one who sets it up. *Action:* Wen will list every outbound address before the group decides.